Priya has joined a platform team and wants an inventory of every place where the team's agents keep what they remember, pulled into the infrastructure code she already maintains.

The Anthropic Terraform provider, installed from `anthropics/anthropic` and currently in public beta, has a data source for this: `anthropic_beta_memory_stores`. It lists memory stores, the containers of memories that get attached to an agent's session. The results arrive in `items`, a read-only list in which each object has `id`, `name`, `description`, `metadata`, `created_at`, `updated_at` and `archived_at`.

```hcl
data "anthropic_beta_memory_stores" "all" {}

output "store_names" {
  value = [for s in data.anthropic_beta_memory_stores.all.items : s.name]
}
```

Because `items` is read-only, Priya reads from it and never sets it. The provider is pre-release software, so later versions may bring breaking changes that require her to update this configuration.